Claude Cowork has three setup steps that come before your first task. First, open Claude. Second, run the guided setup. Third, point Cowork at where the work lives. Once those three steps are done, you can delegate a first task by briefing Claude, stepping away, and returning to results that are ready for review.